Working with a project, its repository and its environment takes a particular set of tools in one Claude marketplace testing connector. For environments there are `create_environment`, `get_environment`, `list_environments` and `request_environment_variables`, along with `request_test_credentials` and `get_boot_check`. For repositories and projects there are `list_source_repositories`, `resolve_project`, `list_projects`, `get_project` and `create_project`. These tools belong to Qlane, the connector that runs an app and tests it in a real browser.